**Q: I'm new to the TRES Finance plugin. When I run the skill that exports third-party addresses, how does Claude actually talk to TRES, and what does it do first?**

The `tres-export-3rd-party-contacts` skill sends every GraphQL call through the `execute` tool of an MCP server named user-tres-finance. An MCP server exposes tools that Claude can call, and `execute` is the one that runs the queries here.

The skill's first step is authentication. It tells Claude to call `get_viewer` with no arguments, which confirms that the session is active, and to note the organization name. Fetching unidentified addresses comes after that, and the organization name later appears in the suggested filename, `tres_3rd_party_contacts_<org_name>_<date>.xlsx`.